The always-blocked files of Anthropic Sandbox Runtime (srt), part of its mandatory deny paths, are nine files that a sandboxed process cannot write even inside an allowed write path. Five are shell config files: `.bashrc`, `.bash_profile`, `.zshrc`, `.zprofile` and `.profile`. Two are git config files, `.gitconfig` and `.gitmodules`. The remaining two sensitive files are `.ripgreprc` and `.mcp.json`.